Every number typed directly into a discounted cash flow (DCF) spreadsheet has to document its origin in a cell comment, written at the moment the cell is created rather than saved for the end. The comment names the system or document, the date, a reference and, where one applies, a URL, using the pattern "Source: [System/Document], [Date], [Reference], [URL if applicable]". The requirement comes from the xlsx skill and is applied to Claude's models by the dcf-model skill in Anthropic's financial-services repository.